Mei, a site reliability engineer, watches the dashboard of the LLM gateway that her developers reach through `ANTHROPIC_BASE_URL`. Now and then a Claude Code request is rejected with a `400` or `422`, yet no developer has reported an error.

A retry tied to tool search can explain this. Tool search defers tools from MCP (Model Context Protocol) servers and is on by default behind a gateway, which adds `defer_loading` fields and `tool_reference` blocks to requests. On v2.1.305 or later, Claude Code can retry a request without tool search after a `400` or `422`. When the retry works, nothing shows on screen, the developer needs to do nothing, and MCP tools load upfront instead.

Claude Code tries tool search again later, at the cost of another rejected request, which is why the rejections recur on Mei's dashboard.